**Q: Same request body, two models. Claude Opus 4.7 accepts it, Claude Fable 5.1 returns 400. The only unusual field is thinking set to disabled. Why?**

That field explains the difference. Claude Opus 4.8 and Claude Opus 4.7 both accept `thinking: {type: "disabled"}`, while Claude Fable 5, Fable 5.1 and Fable 5.2 reject it with a 400 on the Claude API. For the Fable models, leave the `thinking` parameter out of the request entirely. If one code path serves both families, the disabled setting can stay for Opus 4.8 and 4.7, but it must never reach a Fable 5, 5.1 or 5.2 request.